Hana, a documentary editor, wrote a one-page checklist for judging her finished films. It says plenty about the final cut and nothing about her editing steps or her habits at the desk, so it gives no help when she wonders how AI is affecting those.

Claude Academy's course "AI Fluency for Creative Work" divides a creative practice into three layers: Product, Process, and Performance. Its Description and Discernment lesson has creators describe what they make, how they make it, and how they work, and Performance there means your behavior as a working creator. Each layer runs its own Description and Discernment loop, in which you articulate that layer and then turn the articulation into explicit standards. Hana's checklist covers only the finished film, so she would run the loop separately for the other two layers.